**Personal preferences across all Claude Code projects**

A preferred response style, a commit format or a personal convention doesn't need repeating in each repository. Claude Code reads one home-directory file of such instructions at the start of a session in any project on your machine: `~/.claude/CLAUDE.md`. It is loaded together with the project `CLAUDE.md`, not in place of it. Neither file is guaranteed to win a disagreement, since Claude may go with either when their instructions contradict each other.